**Q: Is effort a number I can dial, like 0.7, or a fixed list?**

It's a fixed list of named levels. Claude's effort parameter, which controls how many tokens Claude spends on a response, takes `low`, `medium`, `high`, `xhigh` or `max`, ordered from most token-efficient to most capable. Moving up the list buys capability with more tokens. Moving down gets you faster, cheaper responses and gives up some capability.

Two caveats apply. The top two levels, `xhigh` and `max`, aren't offered on every model, so check that yours accepts them. Also, the general descriptions of the levels are only a guide: when the recommended effort levels for your specific model say something different, follow the model-specific advice.